**Q: I remember reading that Lyft's support got something like 87% faster after bringing in Claude. Do I have that number right?**

Yes. Anthropic's case study on Lyft reports that using Claude reduced the company's customer support resolution time by over 87%. It gives a second headline figure as well: decision-making accuracy improved by over 30%. Both numbers are stated as minimums ("over 87%" and "over 30%"), and both describe Lyft's support operation, where an AI assistant built on the Claude Platform serves riders and drivers. The same case study says the assistant maintains Lyft's brand personality while resolving issues in seconds.